People who want AI fluency training aimed at their own field have nine courses to choose from on Claude Academy. The pK–12 educators course is the largest at 10 lessons. Builders and nonprofits get 9 lessons each, creative work and small businesses 8 each, facilitators 7 and students 5. Educators and pK–12 Train the Trainer have 4 lessons each. Only pK–12 Train the Trainer lists no quiz, while the others list one. The group containing them is named "AI Fluency, for your world".